# Choosing a Prompt for the Slack Plugin: A Decision Guide

The Slack plugin in the claude.com plugin marketplace works with the channels and conversations of a connected Slack workspace. According to its listing, users can analyze discussions, pick out key themes, draw insights from live conversations, synthesize what has happened in channels and draft structured updates, all within their team's collaboration environment and without stepping out of their workflow. This guide matches the plugin's key capabilities to the example prompts that the listing suggests.

**If you need to catch up on one channel,** ask for a channel summary: "Summarize the latest activity in #product".

**When several channels matter over a period of time,** request a digest: "Create a digest of #eng and #sales this week".

**To locate conversations on a topic,** use the capability for surfacing discussions: "Find discussions about Q3 planning".

**For news that the team should read,** have the plugin draft an announcement: "Draft an announcement about the new release".

**If you owe the team a standup update,** the suggested prompt builds it from recent activity: "Generate my standup update from yesterday's activity".

One more key capability has no dedicated example among those five prompts. The Slack plugin also composes and edits messages that are to be sent to Slack.